**Decision guide: four Claude Code switches from 2.1.311 and 2.1.312**

These two Claude Code releases introduced or changed behaviors that an environment variable controls. Each variable below addresses a different situation.

**You want the full system prompt for a custom deployment.** On Bedrock, Vertex, Foundry and Mantle, version 2.1.312 started using the shorter system prompt for model names that Claude Code doesn't recognize. Custom deployment names and inference profile ARNs are examples, and they get the shorter prompt even with Sonnet or Haiku behind them. To keep the full prompt:

```bash
export CLAUDE_CODE_SIMPLE_SYSTEM_PROMPT=0
```

**You want no automatic model switch after a flagged message.** Version 2.1.312 widened these switches to cover unrecognized model names too, custom deployment names among them. To turn the switches off:

```bash
export CLAUDE_CODE_DISABLE_REFUSAL_FALLBACK=1
```

**You don't want model settings loaded from downloads.claude.ai.** Since 2.1.311, Claude Code on Bedrock, Mantle, Vertex and Foundry loads its model settings from a signed file at that host. To stop this:

```bash
export CLAUDE_CODE_MODEL_CATALOG=off
```

**You want to control compaction from a settings file or a mod.** Compaction replaces the conversation with a summary. As changed in 2.1.311, `DISABLE_COMPACT` in a settings file or in a mod's `$.env.set` can turn compaction off but cannot turn it back on. If you leave compaction on, that release also made Claude Code usually request the summary once more when the model's reply lacks one, before the conversation is replaced.

The values are not interchangeable: the first switch takes `0`, the second takes `1`, and the third takes `off`.